A hobbyist game maker has a browser racing game where the car accelerates only while a button on the keyboard stays down. A quick tap barely moves it. She is testing the game with the Claude Messages API browser toolset and needs a sustained press.

The `hold_key` action is made for this. It holds a key or key chord down for a duration and then releases it, whereas the `key` action simply presses a key or chord. She has no new notation to learn: `hold_key` uses the same key names as `key` (common names such as "Return", "Tab", "Escape" and "BackSpace") and the same "+" chord syntax, in which modifiers join a key as in "ctrl+a".

In the API, the call appears as a `BrowserHoldKeyToolUseBlock` with `name: "hold_key"`, `toolset_name: "browser"` and an input of type `BrowserHoldKeyInput`.